Typing `@` in Claude Code opens a menu where an MCP server's resources, the data it offers for attachment, are listed beside your files. Selecting a resource attaches it to the message you are writing. A person could type `@`, choose a spring workshop agenda, and add "Book a room for each talk," and Claude would receive the agenda together with that request.